**Moving self-hosted Claude Managed Agents from 0.15.0 to 0.20.0 on Docker Compose. We import an SDK helper package and mount a few files of our own. Does any of that need touching?**

Both do. Releases after 0.15.0 renamed `cma-onprem` to `cma-server`, so go through your scripts, imports, and alerts and update any that name a command or an SDK helper package. Searching your code and configuration for `cma-onprem` is a practical starting point.

The mounts are a separate fix. On Docker Compose, if you have your own Compose files or mounted files, update the earlier paths in them. Left as they are, the new stack doesn't find your files. Both changes apply to any upgrade that starts from 0.15.0 or an earlier release.